Sending Claude Code to an LLM gateway or proxy in place of `api.anthropic.com` rules out Remote Control, the feature for continuing a session on your machine from a phone, tablet or another browser. If your setup uses a gateway or proxy and you want that feature, look at the environment variable holding the alternate host and unset it. The variable is `ANTHROPIC_BASE_URL`, and any host in it besides `api.anthropic.com` blocks Remote Control.